**Q: Ways to schedule work in Claude Code? Need one that survives closing my laptop.**

There are three, and the cloud one fits your need:

* **Cloud scheduled tasks** (formerly routines) run in the cloud and keep working when your laptop is closed. Create them at claude.ai/code/routines or with `/schedule` in the CLI.
* **Desktop scheduled tasks** run on your machine with access to local files.
* **`/loop`** schedules local tasks on your machine within an open CLI session.

Cloud scheduled tasks in Claude Code are in research preview, including on Enterprise plans, so their behavior, limits, and API surface may change. They require a Pro, Max, Ultra, Team, or Enterprise plan, and Team and Enterprise Owners can turn them off for all members.